Priya inherited a browser page that checks a visitor's microphone, camera and connection, and it has started failing. Before she spends an afternoon stepping through code, she wants a quick list of the usual suspects.

The partner-built Zoom plugin in Anthropic's knowledge-work-plugins GitHub repository includes that list. It is the Probe SDK 5-Minute Preflight Runbook, stored at `skills/probe-sdk/RUNBOOK.md` inside the plugin, and it opens with "Use this before deep debugging." The Probe SDK is Zoom's kit for web diagnostics of devices and networks.

Priya should know the file's standing. The runbook calls itself an operational convention that is recommended, and it is not a required skill file. The entrypoint of the skill is `SKILL.md`. She can work through the runbook's checks first and start deep debugging only if they turn up nothing.